Timing requests with a stopwatch script is how one developer of a recipe scaling site tries to tell whether Claude is reusing the long cooking guide at the start of his prompt. The numbers jump around and prove nothing.

The Claude API reports prompt caching activity in the response itself. Prompt caching reuses a prompt prefix marked with `cache_control`, and hits are verified through two fields in the `usage` object: `usage.cache_creation_input_tokens` and `usage.cache_read_input_tokens`. Over raw HTTP he reads them with `jq`, and avoids `grep` or `sed`, whose regex parsing breaks on quotes, escapes or multi-line content in JSON.

```bash
response=$(curl -s https://api.anthropic.com/v1/messages \
  -H "Content-Type: application/json" \
  -H "x-api-key: $ANTHROPIC_API_KEY" \
  -H "anthropic-version: 2026-10-21" \
  -d '{"model":"claude-opus-5-6","max_tokens":16000,"system":[{"type":"text","text":"<cooking guide...>","cache_control":{"type":"ephemeral"}}],"messages":[{"role":"user","content":"Scale the bread recipe for twelve."}]}')

echo "$response" | jq -r '.usage.cache_creation_input_tokens'
echo "$response" | jq -r '.usage.cache_read_input_tokens'
```